Every setting for automatic summarization of a long Claude Messages API conversation lives in one object. The point at which summarizing begins goes in an object field called `trigger`. A halt after the summary is requested through the boolean `pause_after_compaction`, and the summarization prompt goes in the string `instructions`. Any of these three may be omitted. The object cannot omit its identifier, the string `"type": "compact_20260112"`. It is placed in `context_management.edits`, and the request carries the beta header `compact-2026-01-12`. The feature is called threshold compaction and is in beta.